Describing a task in a conversation is often enough to put a skill to work in claude.ai or the Claude desktop app. Claude compares the task with the descriptions of skills, which are directories of instructions, scripts, and resources, and loads one that is turned on when its description matches. If you would rather choose the skill than rely on that match, the message box has a shortcut: enter `/` and then select the skill.